The `developer` organization role carries permission to create vaults and credentials in the Default Workspace, and the Workspace Developer role carries it in other workspaces. This permission is required for workload authorization grants (WAG), the by-request Claude Managed Agents beta in which a `wag` credential lets an agent call an MCP server as itself. To use it on the Claude API, authenticate with CLI sign-in, Workload Identity Federation, or a Developer API key. Admin API keys aren't supported.